**Q: Where's the import button for Claude memory? Can't find it.**

In Claude's new memory experience, go to Settings > Your Claude and select "Import." If you have the older Settings layout, go to Settings > Memory instead. The import flow then displays two things: the recommended export prompt to run in your other AI service, and a text box where you paste the results. Memory import is available on the web and Claude Desktop for Free, Pro, Max, Ultra, Team, and Enterprise plans. If you belong to an Enterprise organization on the legacy memory experience, the older version of memory from chats, imports aren't currently available to you.